**Decision Guide: Which Role Should You Take Alongside an AI?**

The Claude Academy course AI Fluency for Scientists (beta) names five roles for dividing a research workflow between a person and an AI: you at the front, you in the middle, you at the back, you running the system and you calibrating the system. None of them ranks above the others. The choice depends on the work and on where your judgment matters most. These questions separate the four roles in which you do not lead from the front by framing the question.

**Does one step depend on your judgment more than any other?** Take "You in the middle." Keep that step, for example interpreting the results, and protect it. The AI frames the question, searches the literature, plans and runs the analysis, and drafts the write-up.

**Do you want a complete draft that you hold to your own standard?** Take "You at the back." The AI produces the work from start to finish and you review it. Nothing goes out before it meets the standard you set.

**Is the work routine and repeated?** Take "You running the system." The AI carries the entire workflow and you are not a step in it. You watch how well it performs and repair the weakest step.

**Does the AI go wrong on difficult cases?** Take "You calibrating the system." The AI again does the whole workflow, but it doesn't know what good looks like on the hard cases. You review the hardest ones and explain the errors it made.

Accountability for the work stays with you in all five roles, including those where the AI performs every step.